The Claude Platform release notes record updates to the Claude API. They are one of the help resources for a model migration, meaning a move from a previous Claude version to one of the latest models, such as Claude Sonnet 5.6 or Claude Mythos 5.2. A developer reviews the release notes alongside the migration guide for the target model in order to see what API updates have been made.